Eight kinds of event are put to the user when checking whether an invention has already been made public. A conference demonstration counts among them, as do a paper, a post to a public repo and a product release note. So do publication, a sale, an offer for sale, and showing the invention to a customer under an NDA. This list makes up the public-disclosure intake question of the invention-intake skill, found in the ip-legal plugin of Anthropic's claude-for-legal repository.